A maintainer of `ext-server-card`, a Model Context Protocol (MCP) extension, started drafting a fresh proposal because she assumed the new maturity rules required already-approved work to be approved again.

She can drop the draft. Under the transition in SEP-3392 (Extension Lifecycle, Final, created 2026-09-25), existing extensions needed no new SEP, MCP's formal proposal document. Their existing SEPs count as the SEP for the stage assigned. For `ext-server-card`, classified Beta, that is SEP-2127. Identifiers and wire behavior stay the same.

One job remains. Those older SEPs state no intended destination, meaning whether the extension is heading for Core (the core specification) or Stable (a lasting extension). The Extension Maintainers of each Beta extension, namely `ext-skills`, `ext-tasks` and `ext-server-card`, record one on the extensions page, which lists each extension with its stage.